When a developer opens a new conversation in Claude Code, Claude can still recall important details about the project it is working on. That continuity comes from a file that is added to the context of every future conversation automatically, without the developer having to supply it each time. The file is called CLAUDE.md, and it is where Claude summarizes what it has learned about the project.